**Acknowledge first, process second**

Zoom receives `{ success: true }` with status 200 from the sample Team Chat bot before the bot has done any work on a user's command or button click. The chat reply is sent afterwards, asynchronously, and an error at that stage goes to `console.error` without altering the HTTP response.

```javascript
res.status(200).json({ success: true });

try {
  // switch on actionItem.value and send the reply
} catch (error) {
  console.error('Error processing button click:', error);
}
```

This ordering appears in `routes/webhook.js` of the Zoom plugin's chatbot setup guide (anthropics/knowledge-work-plugins), in both `handleButtonClick` and `handleBotNotification`.